A Claude Console workspace gains access to a program from Anthropic by meeting that program's requirements, and success is visible when the program's status for the workspace reads Active. Getting there means correcting whatever requirement is unmet and then selecting "Rerun." An organization Admin sees the requirements by opening the workspace and choosing "Manage" followed by "Programs," which leads to the Qualifications panel.